Errors a template already had can bury a real regression when a deck built from it is validated, because the template itself may fail the XSD schema. Baselining the schema and slide checks against the original file suppresses those errors:

```bash
python scripts/office/validate.py output.pptx --original src.pptx
```

Relationship, content-type and chart checks are unaffected by the flag and should be read on their own merits. A deck made from scratch omits it:

```bash
python scripts/office/validate.py output.pptx
```

This is the file QA step in Anthropic's `pptx` skill (anthropics/skills on GitHub).